**Q: I want a company border around my Zoom camera. Am I right that I'd draw it on a canvas and leave the middle transparent so my face still shows?**

Yes, that is how the camera mode examples in the Zoom plugin from Anthropic's knowledge-work-plugins repository do it. They build overlays on an HTML canvas and pass them to `zoomSdk.drawImage` as `imageData`. The sample branded frame clears a 1280x720 canvas with `clearRect` so the camera shows through the transparent center, then adds a semi-transparent bottom bar and a border using the canvas context `ctx`:

```javascript
ctx.clearRect(0, 0, 1280, 720);
ctx.fillStyle = 'rgba(0, 0, 0, 0.7)';
ctx.fillRect(0, 660, 1280, 60);
ctx.strokeStyle = '#2d8cff';
ctx.lineWidth = 4;
ctx.strokeRect(2, 2, 1276, 716);
```

A second sample draws a name tag on a small 300x80 canvas and places it at `x: 20, y: 620`.